**Adding commands, agents, hooks and MCP servers to Claude Code from marketplaces**

From October 9, 2025, Claude Code users could pull custom commands, agents, hooks and MCP servers from marketplaces. Teams that wanted plugin configuration at the repository level used `extraKnownMarketplaces`. Authors checking whether a plugin's structure and configuration were valid ran `/plugin validate`, and everyday management went through `/plugin install`, `/plugin enable/disable` and `/plugin marketplace`. Together these formed the plugin system, which shipped in Claude Code 2.0.12.